**The minimum an Agent Skill must declare**

To get a basic Agent Skill working in Claude Code, an author has to supply an identifier and a statement of when Claude should use the skill. Those are the `name` and `description` fields in the SKILL.md frontmatter, and nothing else is mandatory. Pre-approving tools (`allowed-tools`) or choosing a model (`model`) can be added or left out. The fields have two origins: the core set comes from the agent skills open standard, while a few extras such as `model` are Claude Code's additions.